Create Workspace Member is the Claude API endpoint that adds a user to a Workspace as a member. It is called with the HTTP method POST on a path that contains the Workspace's ID:

```
POST /v1/organizations/workspaces/{workspace_id}/members
```

The caller replaces `{workspace_id}` with the ID of the Workspace and sends a body that names the user and the role the new member should hold. The response is a `WorkspaceMember` object describing the membership.